The cleanup step of an async tool loop (Claude Messages API code that runs slow tools in the background) works locally. It writes unsent final results, plus `failed` results for stopped calls, into the `messages` history, and it sends nothing to the API. Anthropic's Python tutorial program exits afterward and throws `messages` away, so those results have no effect there. They count in an application that sends the conversation again later. Such an application should save `messages` as soon as the cleanup has ended the calls, and it should do so even if the loop failed.